The `tres-erp-rule-suggestions` skill in the TRES Finance plugin for Claude Code fetches enrichment data before it applies any ERP rule with the `upsertRule` mutation. A single GraphQL query on `erp(limit: 1)` returns three lists, covering asset classes, wallets and accounts:

```graphql
query {
  erp(limit: 1) {
    results {
      assetClassNames { id name symbol isVerified assetClassId }
      wallets { id address name parentPlatform }
      allAccounts { name value type }
    }
  }
}
```

After this query has run, Claude calls `upsertRule` once for each rule.